A `deployment_run` object in Claude Managed Agents (beta) records one trigger attempt by a scheduled deployment. Besides `type` and `id`, it holds `deployment_id`, `trigger_context`, `session_id`, `error`, `agent` (with type, id and version) and `created_at`. This example is a failed run triggered by the schedule:

```json
{
  "type": "deployment_run",
  "id": "drun_01abc124",
  "deployment_id": "depl_01xyz",
  "trigger_context": { "type": "schedule", "scheduled_at": "2026-05-09T00:00:00Z" },
  "session_id": null,
  "error": {
    "type": "environment_archived_error",
    "message": "environment `env_01abc` is archived"
  },
  "agent": { "type": "agent", "id": "agent_01ghi789", "version": 3 },
  "created_at": "2026-05-09T00:00:01Z"
}
```